A service account can still be a `workspace_user` member of the default workspace after its explicit membership there has been deleted. Deleting the explicit default-workspace row makes the account fall back to its implicit `workspace_user` membership instead of leaving the workspace. This is how the Claude API's Remove Workspace From Service Account endpoint works (`DELETE /v1/organizations/service_accounts/{service_account_id}/workspaces/{workspace_id}`), and the implicit membership that remains persists even if the request is sent again.